Marcus had his MCP App's `domain` and `permissions` settings under `_meta.ui` on the `resources/list` entry. To show his mapping website in an `<iframe>`, he then added a `csp` block to the content item that `resources/read` returns. Afterwards, the two older settings seemed to have no effect in Claude.

Splitting the fields caused this. If `_meta.ui` is set on the content item, Claude ignores `_meta.ui` on the `resources/list` entry. His content item now carries only this:

```json
{
  "_meta": {
    "ui": {
      "csp": {
        "frameDomains": ["https://maps.example.com"]
      }
    }
  }
}
```

Here `frameDomains` declares the origin of the embedded site, the website loaded inside the app's view. Marcus should move `domain` and `permissions` into that same `ui` object, so that `csp`, `domain`, and `permissions` sit together on the content item returned by `resources/read`.